# Which Compliance API activity answers your question?

`GET /v1/compliance/activities` accepts an `activity_types[]` filter. This guide matches common questions to the type to filter on, and notes what each type can and cannot tell you.

**"Did our primary owner accept the Commercial Terms?"** Filter on `user_consent_recorded` and look for `consent_type` equal to `commercial_terms`. The same type covers other consents granted for a specific entity, for instance consumer health consent for an MCP server. `consent_type`, `entity_id` and `entity_type` are always filled in.

**"Did someone take a consent back?"** Choose `user_consent_revoked`. Expect less certainty here: `consent_type`, `entity_id`, `entity_type` and the extra `consent_id` can each be null or missing.

**"Who joined or left the organization?"** Use `claude_user_role_updated` and inspect its two role fields. When `previous_role` is null, the user was added. When `current_role` is null, the user was removed.

**"Did a user set up or drop text-message codes?"** Pick `two_step_verification_method_added` or `two_step_verification_method_removed`, then test for a `method_type` of `"sms"`. The other listed value is `"unspecified"`, and the set may grow, so a value other than `"sms"` is not necessarily `"unspecified"`.

**"Which token is a tunnel's new one after its Cloudflare connector secret was rotated?"** Filter on `tunnel_token_rotated`. It gives the `tunnel_id`, the freshly issued token in `tunnel_token_id`, and sometimes a `reason`.

**"Which token did that rotation invalidate?"** The `tunnel_token_rotated` activity cannot answer this. The earlier token is invalidated, but its id is left out of the record.